# Troubleshooting a Claude Enterprise MCP tunnel that runs on several Docker Compose hosts

A Claude Enterprise MCP tunnel can have a first host (the one set up first) and added hosts. Any connected tunnel client can receive a request, so a request may land on any of them.

## Requests fail after the tunnel has worked for weeks

Look at the certificate expiry date on each host. When the setup component issues the server certificate, the first host alone renews it, about every 60 days. Added hosts hold a copy, and requests fail once a copy expires. Copy `data/tls.crt` and `data/tls.key` from the first host, working through one added host at a time. Give both files owner `65532` and mode `0600`, delete any transfer copy, and create both containers again. Add an alert on each host's expiry date.

If you issue the certificate yourself, the fix differs: renew your server certificate on each host.

## The new certificate is on disk, but the proxy hasn't picked it up

A running proxy doesn't see a file that `mv` or `install` replaced. Creating both containers again loads the new files.

## Results vary from one request to the next

Compare the routes across installs, because every install needs the same ones. Also confirm that each MCP server accepts a request for a session that started through another install.

## A newly added host's status is unclear

After `docker compose up -d`, check the connection and send a tool call. A successful call may have gone through another install, so keep testing until the `mcp-proxy` log on the new host itself shows `request completed` with status `200` or `202`.